If a vault credential in Claude Managed Agents fails to pair with an agent's MCP server, compare the path, the subdomain and any non-default port, since a difference in one of those breaks the match. A URL ending in `…/sse` is not paired with one ending in `…/mcp`. Differences in host capitalization, a default port or a trailing slash are harmless because both URLs get normalized first. The fields being compared are the agent's `mcp_servers[].url` and the credential's `mcp_server_url`.